Is schema-matching JSON from Claude a beta capability on any cloud? It is stable in all seven places where it is offered. On Amazon's side, those are Amazon Bedrock, Amazon Bedrock (bedrock-runtime) and Claude Platform on AWS. On Google's side, both the Anthropic managed and the Google managed forms of Claude Models on Google Cloud are included. Microsoft Foundry and the Claude API complete the list. The capability, in which a response follows a JSON schema that accompanies the request, is named structured outputs.